**`static_bearer` credentials in responses**

A `static_bearer` credential stores a fixed bearer token, such as an API key or personal access token, for an MCP server in a Managed Agents vault (Claude API, beta). When the API returns such a credential, `auth` has just two fields: `type`, equal to `"static_bearer"`, and `mcp_server_url`. The `token` supplied in the create request is omitted.

```json
{
  "auth": {
    "mcp_server_url": "https://example-server.modelcontextprotocol.io/sse",
    "type": "static_bearer"
  }
}
```